**`"access_type": "passthrough"` on user profiles you bill**

`passthrough` is the `access_type` value that a user profile needs when Anthropic has limited your organization to billing customers in Claude Platform OAuth linked billing (beta). With any other value, the Claude API refuses requests for that profile with `403 linked_billing_required`. Update the profile with:

```json
{
  "access_type": "passthrough"
}
```

Allow about 10 minutes for the change to take effect, since a request sent sooner may still be refused.